**Questions and Answers: Is a Multi-Index RAG Pipeline Worth Building?**

These answers draw on the Python hybrid search pipeline in the Claude Academy course on Claude with Google Cloud's Vertex AI. There, a `Retriever` class merges vector search and BM25 keyword search for retrieval-augmented generation (RAG) using Reciprocal Rank Fusion (RRF), a method that scores chunks by rank position.

**Does hybrid search change what gets retrieved?**
It did in the course's test. For "what happened with INC-2023-Q4-011?", vector search by itself put Section 3 (Financial Analysis) right after Section 10 (Cybersecurity Analysis). The hybrid pipeline gave much better results: Section 10, the incident report itself, followed by Section 2 (Software Engineering) as relevant context, and then Section 5 (Legal Developments).

**What happens when the two searches disagree?**
Each chunk earns 1/(k + rank) from each list, and the terms are added. Suppose vector search orders three sections 2, 7, 6 and BM25 orders them 6, 2, 7. With k set to 1 for clearer results (60 is typical):
- Section 2 gets 1/(1+1) + 1/(1+2) = 0.833.
- Section 6 gets 1/(1+3) + 1/(1+1) = 0.75.
- Section 7 gets 1/(1+2) + 1/(1+3) = 0.583.

The merged order is 2, 6, 7. Placing first and second beats placing third and first.

**Can another kind of search be added later?**
Yes. The design is modular: any index implementing the same `search()` and `add_document()` methods can join, for example one built for named entity recognition or for particular document types. The `Retriever` then folds that index's results into the final ranking automatically.